An auditor shadowing a client's setup notices that things seem to pause right after the wallets were added. The client has many wallets, some years old, and she asks whether something has stalled.

This is Step 2 of the `tres-onboarding` skill in the TRES Finance plugin for Claude Code, called Data Collection (Commit). Claude invokes the `tres-data-collection-commit` skill, which triggers on-chain data collection for the wallets that were just uploaded in Step 1. The skill warns that this commit may take some time depending on the number of wallets and their history, so a long wait is plausible for an account like this one.

The transition line allows for either state: "Data collection is in progress / complete. Next, let's validate that the balances TRES pulled match what's actually on-chain."